A backend developer notices that her team's assistant drags whenever a question needs several lookups. Each lookup seems quick on its own, and a colleague doubts that trimming a fraction of a second from each one would matter.

Anthropic's case study on Shopify argues that it does. When a merchant asks Sidekick, Shopify's Claude-powered commerce assistant, something that needs multiple pieces of information, Sidekick orchestrates tool calls, the individual lookups and actions behind an answer. Some run in parallel and some in sequence. The case study says each call benefits from Google Cloud's reduced latency, and that every hundred milliseconds saved per tool call compounds into natural, flowing conversations. The developer can point her colleague to that compounding: a single interaction with Sidekick may execute multiple tool calls, so a small saving is repeated across them.